**Q: Swapping the model name in our agent from Claude Opus 5.5 to Claude Sonnet 5.5 and touching nothing else. Does the effort level carry over if we never set one?**

No. Effort is the request setting that trades cost for intelligence, and when you leave it unset, each model uses its own default. Among the models measured on Anthropic's internal agentic-coding benchmark, Claude Opus 5.5 defaults to `medium`, while Claude Sonnet 5.5 and Claude Fable 5.1 default to `high`. Claude Fable 5.2 also defaults to `high` on the Messages API.

Your swap therefore changes two things at once: the model, and the effort level, which moves from `medium` to `high`. To compare the two models at the same level, set effort explicitly on both.